A call center director preparing a budget pitch needed a real company's numbers on what a customized AI model did for support staff. SK Telecom, one of the largest telecommunications operators in South Korea, supplied such an example in Anthropic's July 10, 2024 announcement on fine-tuning Claude 3 Haiku in Amazon Bedrock. SK Telecom trained a custom Claude model, drawing on its industry-specific expertise, to improve support workflows. Fine-tuning means creating that kind of customized version of a model. Eric Davis, Vice President, AI Tech Collaboration Group, said: "By customizing Claude, we've seen a 73% increase in positive feedback for our agents' responses and a 37% improvement in key performance indicators for telecommunications-related tasks." The director cited both figures as SK Telecom's own reported results.